**My typed client chokes on the `group` field in the Claude API's org rate-limit entries because it's not always the same object. Which variants should I handle?**

Plan for six. In a `BetaOrganizationRateLimit` entry, returned by the beta endpoint `GET /v1/organizations/rate_limits`, `group` tells you which rate-limit group the entry's limits apply to. It is one of these objects:

- `BetaOrganizationRateLimitModelGroup`
- `BetaOrganizationRateLimitBatchGroup`
- `BetaOrganizationRateLimitTokenCountGroup`
- `BetaOrganizationRateLimitFilesGroup`
- `BetaOrganizationRateLimitSkillsGroup`
- `BetaOrganizationRateLimitWebSearchGroup`

Model the field as a union of those six types, so that entries for a model family and entries for API-surface categories, such as the Message Batches API or the web search tool, all deserialize.